Active use of Claude in one's own research is what Anthropic looks for in scientists applying to the PhD Track of its campus program. More generally, applicants are expected to have a degree of AI fluency and Claude proficiency, though nobody has to be an expert across every area. Anthropic sets these expectations for students applying to become Claude Campus Ambassadors.